**Questions from an administrator handling blocked developers on a Claude apps gateway**

*What exactly does a blocked developer's request return?*
Once someone is over any spend cap, calls to `/v1/messages` come back with `429`, the error type `billing_error`, and `x-should-retry: false`. A `retry-after` header counts the seconds until the cap's period ends.

*Can the error tell people where to ask for more?*
Yes. The gateway appends `admin.blocked_message` when it is set, which produces text such as:

```text
spend limit reached · resets Dec 1 · request an increase at https://go.example.com/claude-limits
```

*A developer is over both a daily and a monthly cap. Which date appears?*
The message describes whichever exceeded cap resets last, and gives that reset date in UTC.

*Why does one developer's message show no date?*
On a current gateway server, a `"0"` cap has no date in its message, because a reset does not lift it. That developer stays blocked until an administrator raises the cap. Caps above $0 end the block either when they are raised or when they reset.

*How should I authenticate when I raise a cap by hand?*
Prefer a gateway bearer token whose `groups` claim includes one of the groups in `admin.admin_groups`. It carries full access to the admin API, and the audit log records the change as `oidc:<sub>`, using your OpenID Connect user ID from the identity provider.